Step 5, Industry Analysis, belongs to Task 1 (Company Research) of the initiating-coverage skill, which ships in the equity-research plugin of Anthropic's financial-services GitHub repository. The step has four parts: define the industry, size the market, research growth drivers, and understand industry structure. The first part, defining the industry, covers three items: the industry classification (NAICS/SIC), the industry's scope and boundaries, and any related or adjacent industries.